**Named values in Claude Desktop's saved bootstrap record**

The record that a Claude Desktop device keeps from its last applied bootstrap server response stores a fixed group of values, each only when the response sets it. A bootstrap server is the organization's HTTPS endpoint for per-user configuration. The values are `deploymentOrganizationUuid`, `deploymentDisplayName`, `disableEssentialTelemetry`, `disableNonessentialTelemetry`, `disableDeploymentModeChooser`, `microsoftAuthBroker`, `modelCatalogUrl`, and `quickEntryDefaultShortcut`. Some restrictions that the response turns on are stored too, for example `isLocalDevMcpEnabled` set to `false`. The app applies them at the next launch until it applies a new response, and signing out deletes them.